`anthropic_federation_rules` is a data source in the Anthropic Terraform provider, which is installed from the Terraform Registry with `source = "anthropics/anthropic"` and is in public beta. The data source lists federation rules, the rules that accept tokens from an issuer and mint access tokens in exchange. Its results appear in `items`, a read-only list of attributes with one entry per rule. Because the provider is beta pre-release software, Anthropic warns that breaking changes may require updates to a configuration.